Because a first attempt at grouping research notes is rarely the best one, notes should be free to move from one cluster to another as sorting goes on. The same approach keeps a single observation on each note and lets categories arise from the data instead of fixing them in advance. These are rules of affinity mapping, a collaborative way to cluster observations, quotes and data points, as taught by the synthesize-research skill in the product-management plugin that Anthropic publishes in its anthropics/knowledge-work-plugins GitHub repository.